`docker compose up --build -d cma-server` starts only the server's service when you restore a self-hosted Claude Managed Agents database on Docker Compose. Stacks that use `docker-compose.scale.yml` add `lb` at the end so that the load balancer starts too:

```bash
docker compose up --build -d cma-server lb
```

If the old release, the one your backup came from, is earlier than 0.16.0, it has earlier service and command names. Use those names from this step onward, on Docker Compose or on Kubernetes.